**I've rewritten my prompt five times and Claude still sometimes drops a field or gives me a string where I wanted a number. More prompt tuning?**

Stop tuning and switch to structured outputs on the Claude API. Invalid JSON, missing fields, inconsistent types and other schema violations that survive careful prompting are exactly what the feature addresses. You send a schema in `output_config.format` with `type: "json_schema"`, and a supported model such as `claude-opus-5-6` returns a response that follows that schema.

The stakes are highest when code consumes the answer, since one absent field is enough to break whichever step runs next. Keep some error handling anyway: in rare cases a response might not match the schema.